On the "Model deprecations" page of Claude Platform, each Claude model's lifecycle status appears together with Anthropic's retirement commitment for it. A retirement commitment concerns when a model may be retired. Claude Sonnet 5 illustrates the pairing: its status is "Active (legacy)", and its retirement is set for not sooner than June 30, 2027. The page records these commitments for every Claude model, and it can be read at https://platform.claude.com/docs/en/about-claude/model-deprecations.